**Q: Which Agent SDK option decides whether my agent stops to ask before it uses a tool, and what can I set it to?**

That is the permission mode. In the Claude Agent SDK it is spelled `permission_mode` in Python (a field on `ClaudeAgentOptions`) and `permissionMode` in TypeScript (a field on `Options`), and it controls whether the agent asks for approval before using tools.

It takes one of six values: `"default"`, `"acceptEdits"`, `"plan"`, `"dontAsk"`, `"auto"` and `"bypassPermissions"`. As a starting point, use `"default"` with a tool approval callback for interactive applications and `"acceptEdits"` for agents that edit files on a dev machine. Reserve `"bypassPermissions"` for CI, containers or other isolated environments. The SDK evaluates the active mode together with your allow and deny rules in a fixed order.